A conference scheduling tool uploads speaker handouts to Claude, and they only matter for the few days around each event. Its Go developer keeps a table of upload dates to work out by hand when each handout should stop being usable.

The Claude Files API can take a lifetime at upload. In the Anthropic Go SDK (`client.Files`, no beta header, SDK 1.65.0 or later), the `ExpiresInSeconds` field of `anthropic.FileUploadParams` sets when the file expires. The value is a whole number of seconds from 3,600 (1 hour) to 7,776,000 (90 days), and it is counted from the upload.

```go
meta, err := client.Files.Upload(ctx, anthropic.FileUploadParams{
    File:             anthropic.File(handout, "handout.pdf", "application/pdf"),
    ExpiresInSeconds: anthropic.Int(259200),
})
```

Here `handout` is an opened file and 259,200 seconds is three days. A ten-minute or six-month lifetime would fall outside the allowed range.